`medium` is the level a Claude API request to Claude Opus 5.5 gets when the developer hasn't chosen a thinking depth. The value is the default of the effort parameter, the control for how deeply this model thinks. Effort steers the thinking but does not remove it. Claude Opus 5.5 itself decides how much to think, in a mode that is always on and has no off setting. The name of that mode is adaptive thinking.